A claude.ai connector URL such as `https://docs.abc123.tunnel.anthropic.com/mcp` can be read in three pieces. The ending `/mcp` is the path of the private Model Context Protocol (MCP) server. The leading `docs` is a name that the organization chose for a route, which points to that server's internal HTTP or HTTPS URL. What remains, `abc123.tunnel.anthropic.com`, is the tunnel domain, and every Claude Enterprise MCP tunnel has one.